A go-to-market strategy becomes commercial activity through recurring tasks: keeping the CRM clean, reporting on the pipeline, running outbound sequences and content pipelines, arranging analyst briefings and maintaining newsroom and PR cadences. At the Scale stage, when a startup has to build a real go-to-market function, these cycles need something to run them. Anthropic's Founder's Playbook points to Claude Cowork for that role and calls it the "tactical execution layer."